The Levels connector is listed in the Claude marketplace at claude.com/marketplace/plugins/levels. It brings a user's Levels glucose, meal and lab data into Claude. Once the data is there, the user can ask about it in plain language and can log new entries directly from the chat. Levels itself is a service that connects a continuous glucose monitor, food logs and lab results.